**Q: I'm new to running Claude Code outside the interactive terminal. Could someone show me a full command that starts up fast and gives streaming JSON output?**

Here is one that asks Claude Code to summarize a codebase:

```
claude -p "summarize this codebase" \
    --output-format=stream-json \
    --verbose \
    --bare
```

The `-p` form runs Claude Code non-interactively on the prompt you give it. `--output-format=stream-json` selects the output format, and `--verbose` is included next to it. The last flag, `--bare`, is what speeds things up, with startup around 10× faster than the default, in which Claude Code searches for local `CLAUDE.md` files, settings and MCPs. If your run needs a system prompt, MCP servers or settings, pass them with `--system-prompt`, `--mcp-config` and `--settings`.